**How the Binder Gauntlet screen turns a sequence into a score**

The Binder Gauntlet skill (anthropics/life-sciences repository) scores candidate binders by predicting their complex with a target. Its back-test sent twenty-six public sequences through the screen exactly as `rubric.md` Part 3 describes it, always against residues 18–132 of PD-L1 (UniProt Q9NZQ7), a construct of 115 residues.

Three programs make up the screen. ESMFold2 appears twice, once in a fast single-sequence configuration and once in a full configuration given the target's alignment; Protenix, also given the target's alignment, is the third. The back-test used accelerated open builds, and other builds of the same programs may differ in the second decimal.

Each program is run with five seeds, and the best seed is kept. Confidence in the predicted interface is expressed as ipSAE (Dunbrack, 2025), which has a value for each chain direction; the screen takes the lower one. Averaging the three programs gives the score called "all three". In the back-test the binder was always folded from its sequence alone, and no similarity filter was applied.

Only one chain per binder is accepted, which matters for antibodies. Each variable region (Fv) was therefore built as a single chain in two orders: heavy variable domain, (Gly₄Ser)₃ linker, light variable domain, and the reverse. These constructs were made for the back-test. None is a marketed format, none of the deposited structures resolves a linker, and the two orientations of an antibody are not independent observations.

The alignment requirement shaped one control. Barstar paired with its own partner barnase (PDB 1BRS) served as a scale control and reached 0.89 on both ESMFold2 configurations. No alignment exists for barnase, so the full configuration ran in single-sequence mode and Protenix was not run on the pair.